**Why Remote Control asks for Face ID or a passkey**

A member opens a Claude Code Remote Control session and sees one prompt for Face ID, Touch ID, Windows Hello, or a passkey. The prompt appears because their sign-in is over 18 hours old, and confirming presence refreshes it; signing in again works too. Some members get a full sign-in instead: those in a browser or the desktop app with no account passkey usable on that device, and those on a phone lacking biometrics. This check comes from the Trusted Devices setting.